# Adapting an existing OAuth server for Claude Managed Agents: what changes and what stays

Many authorization servers issue refresh tokens by habit. A server that starts accepting workload authorization grants needs a different token response. A workload authorization grant is a short-lived JWT that Anthropic sends to your token endpoint to identify an agent in Claude Managed Agents and its organization. The feature is in beta and available by request.

**What changes: renewal.** Leave the refresh token out. When an access token needs replacing, Anthropic signs a new grant. Your part is to state the token's lifetime: always send `expires_in`, because Anthropic relies on it to renew before the token expires.

**What to confirm: the audience.** Once a grant passes every check, return a bearer token whose audience is limited to the `resource` value in the token request. For a request with `resource` set to `https://mcp.example.com/mcp`, that URL is the audience.

A successful response has this shape:

```json
{
  "access_token": "eyJhbGciOiJSUzI1NiIs...",
  "token_type": "Bearer",
  "expires_in": 300,
  "scope": "tickets:read"
}
```

The four fields carry the token itself, its type (`"Bearer"`), its lifetime (300 is an example value) and the granted scope.

**What stays: errors.** A failed check calls for a standard OAuth error, for example `invalid_grant` or `invalid_scope`.

**What stays: token validation at the MCP server.** The access token comes from your own authorization server, and the MCP server validates it the same way that it validates any other access token. The checks on the grant's issuer, signature, type and replay all belong to the token endpoint.